**Briefing: Adopting the Pinecone Plugin for Claude Code**

**What it is.** The Pinecone plugin is listed in the Claude plugin marketplace on claude.com. It integrates the Pinecone vector database into Claude Code, so database work becomes part of the Claude Code workflow.

**What it is for.** According to its listing, the plugin is a toolkit that lets a developer manage vector indexes, query data using natural language, and prototype semantic search applications rapidly. The listing says that all of this is done without leaving the editor.

**What it needs.** The Pinecone plugin requires a Pinecone API key. The key is supplied through an environment variable named `PINECONE_API_KEY`, and that variable must already be set when Claude Code starts. Setting it is therefore a step to finish before launch.

**How to get an account.** Pinecone offers a free account, and the sign-up is at pinecone.io.

**Where to find help.** The plugin includes a slash command, a command typed in Claude Code with a leading forward slash, for setup questions and for problems:

```
/pinecone:help
```

Running `/pinecone:help` provides both guidance on setup and troubleshooting.